**Q: Could someone show me a curl command for updating a federation issuer in the Claude API? I'm unsure about the URL and headers.**

POST a JSON body to the issuer's URL. This example renames a federation issuer, your organization's registered external OIDC identity provider:

```bash
curl https://api.anthropic.com/v1/organizations/federation_issuers/$FEDERATION_ISSUER_ID \
    -H 'Content-Type: application/json' \
    -H 'anthropic-version: 2026-10-21' \
    -H "Authorization: Bearer $ORG_ADMIN_TOKEN" \
    -d '{"name": "github-actions"}'
```

Set `FEDERATION_ISSUER_ID` to the ID of the issuer. The shell variable `ORG_ADMIN_TOKEN` must hold an OAuth access token with the `org:admin` scope, obtained from `ant auth login --scope org:admin` or a workload identity federation rule; an Admin API key is not accepted. All body parameters are optional, so replace the `-d` payload with the fields you want to change.